**Q: How long can a Claude Haiku 5.5 reply be, and must I redo my `max_tokens` settings from Claude Haiku 4.5?**

The ceiling is 128k output tokens on Claude Haiku 5.5, twice the 64k that Claude Haiku 4.5 allows. Your existing `max_tokens` values stay valid, so the larger ceiling forces no edit.

Review the small values anyway. Adaptive thinking is on by default for Claude Haiku 5.5, and the tokens spent thinking count toward `max_tokens`. A tight limit can be used up early, so the response stops after a `thinking` block and before any text appears. A router that expects a one-word reply and caps output very low is the kind of call to retest.